**Lookup guide: matching a question to the April 15, 2024 changes in Anthropic's Consumer Terms of Service**

Anthropic's revision of its Consumer Terms of Service, effective April 15, 2024, had four headline items: enhanced clarity, the "Provider" definition, software updates, and open source. This guide shows which item bears on which kind of question.

**When the question is about liability provisions and other companies,** look to the "Provider" item. The term "Providers" includes Anthropic's affiliates, licensors, distributors, and service providers. Anthropic clarified in this update that those parties are intended third-party beneficiaries of specified disclaimers and limitations of liability, meaning that those particular provisions are intended to benefit them too.

**When the question is about licenses on code within Anthropic's software,** the open source item applies. The update clarified that open source software may be included in Anthropic's software, and the revised terms described how the license terms of that open source software interact with the Consumer Terms of Service.

**When the question is about getting new versions,** the matching item is software updates, where Anthropic clarified its terms, including on automatic updates.

**When the question is why the document looks or reads differently from an earlier copy,** the enhanced clarity item is the likely explanation, since the terms were reorganized and simplified.

A question that fits none of these four categories was not among the key changes that Anthropic highlighted for the April 15, 2024 update.